Claude for Word, the add-in that brings Claude into Microsoft Word, can connect through Amazon Bedrock, Google Cloud Vertex AI, Microsoft Foundry, or an LLM gateway. An admin can deploy it that way without individual Claude accounts. On any of these connections, the available models come from the platform itself and from the admin's configuration. The organization's Claude.ai model access settings do not determine the list in that case.